Every diff that a tabletop role-playing companion's developer runs between back-to-back Claude API requests flags the same line, in the block that used to be the last one:

```json
"cache_control": {"type": "ephemeral"}
```

He suspects this line is destroying his prompt cache and considers pinning it in place. It is a false lead. `cache_control` marks a cache breakpoint, and in a multi-turn conversation it goes on the last content block of the newest turn, so it always differs between adjacent requests. The moving marker is not an invalidator: blocks that carried it earlier are still cache hits.

He should strip all `cache_control` markers from both logged payloads and then diff them. Whatever divergence remains first, within the part of the prompt that both requests share, is the real cause of the misses.